**After a customer linked again, some of our workers succeed and others get 401s or 403s. They cache tokens. Related?**

Very likely. In Claude Platform OAuth linked billing (beta), a customer's access token works only for the connection that issued it. Once that connection ends, its token can draw 403 `user_profile_billing_not_authorized` or 401 `authentication_error`, even though the customer has linked again. Replace the cached value with the new connection's access token.

If the status reads `connected`, the request is correct, the token is current, and about 10 seconds have already passed since the code exchange, a continued `user_profile_billing_not_authorized` needs escalation. Send a refused request's ID to Anthropic support, or to your Anthropic account team if you have one.